`bypassPermissions` mode in Claude Code, with Bash sandboxing on, lets a command connect to a host you haven't allowed with no network prompt. An unsandboxed command can likewise run with no permission prompt, apart from actions no mode auto-approves. `plan` mode depends on it: there, a command can connect to such a host if `bypassPermissions` mode is available, and otherwise you're asked. A denied domain, `strictAllowlist`, or managed `allowManagedDomainsOnly` can still refuse the host first.